**Removing a memory an agent should no longer keep**

During a review of a Claude Managed Agents memory store, the beta feature for cross-session agent memory, you may find an entry that no longer belongs there. Removing it through the API takes two identifiers: the ID of the memory and the ID of the store holding it. The Python SDK accepts them in `memories.delete`, with `mem` as the unwanted memory and `store` as its store:

```python
client.beta.memory_stores.memories.delete(mem.id, memory_store_id=store.id)
```